**Q: We removed the IAM roles from our old Enterprise Frontier Safeguards S3 bucket. If someone picks it for a workspace again, the Claude Console would block the save, wouldn't it?**

Don't count on that. In two cases, Anthropic doesn't check a **Draining** bucket (one that a workspace used before and none uses now) ahead of the save: on Claude Platform on AWS, and when your roles have fixed names. In those cases the save can succeed even though Anthropic can't write to the bucket.

The rule for customer-owned storage in Enterprise Frontier Safeguards (EFS, in beta) is to leave the bucket unselected for any workspace until its IAM roles are back. If CloudFormation created the roles, contact your Anthropic account team before selecting it.